**Q: Do I need to create a second Claude Managed Agents agent just to have one session run its inference in a different geo?**

A: A second agent isn't necessary. The `inference_geo` setting controls where model inference runs, and it can be applied at two levels. When you create the agent, you set `inference_geo` inside the `model` object, which pins the geo for that agent. You can also override it for a single session, which is the case you describe: keep the one agent and apply the override to that session. Both options arrived on August 7, 2026.